A project tag key's values can be added and listed from Rust, but their resource in the Anthropic Rust SDK offers no call that updates or deletes one. Both available requests target `/v1/organizations/apps/project_tag_keys/{project_tag_key_id}/values`. A `POST` creates a value and yields `BetaProjectTagValue`, and a `GET` yields `Page<BetaProjectTagValue>`. The matching beta methods are `create(ValueCreateParams)` and `list(ValueListParams)` on `client.beta().organization().apps().project_tag_keys().values()`.

```rust
// params: ValueListParams
client
    .beta()
    .organization()
    .apps()
    .project_tag_keys()
    .values()
    .list(params)
    .await
// returns Page<BetaProjectTagValue>
```